**`role_ids` came back null on my Anthropic RBAC group in Terraform. So the group has no roles attached?**

Not necessarily, because `null` has a different meaning here. For the Anthropic Terraform provider's `anthropic_beta_rbac_group` resource, the read-only `role_ids` attribute lists the RBAC Role IDs attached to the group, and a `null` value signals that role data was temporarily unavailable. It says nothing about whether roles are attached.

An empty list is a separate result from `null`. To tell the two situations apart, retry the read, as the provider's reference advises: "retry to distinguish from an empty list." Until a retry returns a list, treat the group's roles as unknown.